A director of engineering keeps a list of useful internal tools that never get built, because no one can justify assigning people to them. He asks whether an AI model changes which items on such a list are worth doing. EvenUp, the personal injury legal AI company, offers one data point in Anthropic's case study. Emre Yamangil, its Principal Machine Learning Engineer, described two internal projects his team built with Claude. One is an AI cost-and-forecasting system that came to steer EvenUp's model decisions. The other is a set of agents that debug the company's other agents. Yamangil's assessment of the pair was direct: "Neither project would have ever been staffed on its own. Both exist now."